**Decision guide: when something goes wrong during `modernize-transform`**

The `modernize-transform` command in the code-modernization plugin for Claude Code gives Claude a specific response for several problems that can arise while proving that a rewritten module matches its legacy version.

**A comparison test cannot find its fixture or legacy oracle.** The oracle is the old behavior that the test checks against. The test must fail; skipping is never allowed. If the oracle could not be reached, Claude fixes that and does not report the suite as passing.

**A timestamp or generated id differs between old and new outputs.** These fields legitimately vary, so a mask is appropriate. Claude states what the mask hides, and it masks nothing that falls outside legitimate variation.

**A floating-point value is printed slightly differently by another compiler or math library.** Masking is not the answer. The case receives a `tolerance` of type `rel` or `abs`, plus a `why`. The tolerance covers numbers written with a decimal point or exponent, all other bytes still have to match exactly, and the comparison result lists it.

**A difference is to be accepted.** It is entered, with a reason, in the case's `approvedDifference`. Acceptance belongs to a person alone.

**The report refresh fails, or `python3` is missing.** At the end of the command, Claude reports tests passing, cases executed, lines of legacy retired and where the artifacts are, then refreshes the report for the system:

```
python3 "${CLAUDE_PLUGIN_ROOT}/scripts/build_report.py" $system
```

Because this refresh is only a convenience, Claude mentions the failure in one line and carries on.